**Users say my Claude Managed Agents app feels dead: nothing while tools run, then a wall of text. One fix or two?**

Two, because those are separate waits.

Async tools address the silence during tool calls. They let the agent keep working and respond to your messages while its calls are still running.

Event deltas address the wall of text. They are live previews of the agent's response text, delivered on the session event stream while the model is still generating it, so your interface can display the words as they arrive.

Use async tools for responsiveness during tool calls and event deltas for progressive display of the reply.